Scientific research labs and advanced manufacturers made up the first group to which Anthropic opened a research preview announced in the Claude changelog on Aug 27, 2026. Entry was handled through applications. The preview covered a shared specification that AI agents use to safely operate lab and manufacturing devices, which Anthropic calls the Model Hardware Standard, or MHS.